**Attaching installation hints to an MCP Server Card**

Suppose a vendor wants installation hints to travel with the discovery document for its remote Model Context Protocol (MCP) server. The MCP Server Card format has no package-installation types for this, so SEP-2127 (Final, created on 2026-01-21) points such vendors to namespaced `_meta`, the card's optional slot for non-standard metadata. Information can also flow toward the MCP Registry, whose entries are able to embed a card's remote information or simply reference it.